**Message thread or session thread: which feature is meant**

"Message thread" refers to a beta feature that exists only on the Claude Messages API, where the `thread` field on `POST /v1/messages` has the server keep a conversation for a short time. "Session thread" refers to a thread inside a Managed Agents session. The shared word does not indicate a shared mechanism: session threads are a separate Claude Platform feature and have endpoints of their own.